Grader selection for an eval of a Claude-powered app applies two tests. The method must fit the shape of the app's output, and it should be the least costly option that genuinely measures what the app's owner cares about. The deciding question is whether the output space is constrained or open-ended. A constrained output, such as a number, a label from a closed set or structured data, suits a programmatic check written in code. Free-form prose with many valid phrasings makes such a check brittle, so it calls for a judge that reads and assesses the text.